**Code review: extending `run_tool` from one tool to three**

*Change under review.* A Python reminder assistant, built by following the Claude Academy course on Claude with Google Cloud's Vertex AI, had a dispatcher that handled only `get_current_datetime`. A dispatcher is the function that turns a tool name requested by Claude into a function call. The update adds two branches.

```python
def run_tool(tool_name, tool_input):
    if tool_name == "get_current_datetime":
        return get_current_datetime(**tool_input)
    elif tool_name == "add_duration_to_datetime":
        return add_duration_to_datetime(**tool_input)
    elif tool_name == "set_reminder":
        return set_reminder(**tool_input)
```

*Consistency.* All three branches have the same shape. Each tests `tool_name`, invokes the matching function with `tool_input` expanded into keyword arguments by `**`, and returns the result.

*Coverage.* The branches match the three needs of the reminder system. Claude has to know the current date and time, which `get_current_datetime` supplies. The course notes that Claude isn't perfect with date-time addition, so `add_duration_to_datetime` does that work in code. Finally, `set_reminder` provides the way to set a reminder.

*Requested test.* Run the course's multi-tool prompt: "Set a reminder for my doctors appointment. Its 177 days after Jan 1st, 2050." It exercises both new branches. In the course's run, Claude began by explaining what it needed to do, called `add_duration_to_datetime` to arrive at June 27, 2050, and finished by calling `set_reminder` with that date. Inspect the conversation history for those two calls in that order.